**New admin here. Which folder do I delete to uninstall what Claude Desktop put on a remote machine, and does that clear the Claude Code data too?**

Delete `~/.claude/remote/` in the home directory of the user that Claude Desktop logs in as. On a Linux or macOS remote machine, that folder holds Claude Code and Desktop's helper program, `server`, which Desktop installs for SSH sessions. Deleting it is the final step. Before that, quit Desktop on each computer the user connects from, since Desktop reinstalls both programs when it connects, and end the Claude Code processes, the `server` processes and any background programs that Claude Code left.

This doesn't clear Claude Code's own data in `~/.claude/`, such as session transcripts. Removing that data is a separate step.